`async_tools_unsupported` (status 400) is returned while you create a session in Claude Managed Agents (beta, header `managed-agents-2026-04-01`). Its message contains one of two phrases: `does not support async tools` or `is not available for this session`. Omitting the `async_tools` field resolves either one. As alternatives, choose a supported model for the first phrase, or contact support for the second.